**Q: I'm new to Claude Managed Agents on Amazon Bedrock and keep running into the term `memory_store`. What is it, and how does an agent's session get hold of one?**

A `memory_store` is a named container for agent memories. In the beta API on Amazon Bedrock it is an object with its own ID (`memstore_...`), a `name` and a `description`. An example is a store named "User Preferences" and described as "Per-user preferences and project context."

To give a session a store, you attach the store through the session's `resources[]`. In API responses the store is represented by the `BetaManagedAgentsBedrockMemoryStore` object, whose `type` field reads `"memory_store"`. A store can also be archived with `POST /anthropic/v1/memory_stores/{memory_store_id}/archive`, which can't be undone.